Priya is on call for a payments team. Whenever an alert fires, she takes screenshots of Datadog graphs and pastes log lines into the team's channel so that Claude can help her find the cause. By the time Claude answers, she needs different numbers and starts copying again.

The Datadog connector for Claude Tag removes the copying. Once an admin connects Datadog, Claude can query metrics, logs, and monitors itself during debugging, in any channel where the connector is on. An admin adds it under **Organization settings > Claude Tag > Claude's connectors**.

Priya doesn't have to hand over her Datadog login. Claude connects with its own credential, not a person's: an API key and an Application key, both created under a service account in Datadog.